Marisol writes workforce reports for a nonprofit. She asks Claude for a draft, copies it into her document and closes the chat, and only days later wonders which figures she should have double-checked. A sticky note on her monitor reading "verify!" has not helped.

Anthropic has published a skill for this problem, called discernment-nudge. Discernment here means judging whether an AI's output is accurate and relevant. The skill detects complex tasks and prompts Claude to offer nudges for further validation, so Marisol sees opportunities to check the work before she leaves the chat. In Anthropic's own example, the skill triggered after a user asked for a report on workers in the City of Philadelphia.

To set it up, Marisol asks Claude to install the discernment-nudge skill. The skill points out chances to verify, and she still does the verifying herself.